The skill description listing cap in Claude Code, which limits how many characters of a skill's description are listed, was raised in version 2.1.105. It went from 250 characters to 1,536 characters. The same release added a startup warning that appears when descriptions are truncated, so cut-off text is reported when Claude Code launches.